The 3-statement-model skill's SEC filings reference, in the model-builder plugin of Anthropic's anthropics/financial-services repository, makes locating the filing its first step and uses SEC EDGAR for it. The URL pattern it gives has a `[TICKER]` placeholder in the `CIK` parameter:

```
https://www.sec.gov/cgi-bin/browse-edgar?action=getcompany&CIK=[TICKER]&type=10-K
```

For quarterly data, the reference says to use `type=10-Q` in place of `type=10-K`.